Estimating effort for a florist's card-message writer on Azure Kubernetes Service (AKS), a developer budgets for two HTTP exchanges plus a background timer that renews credentials. With Entra Workload Identity and the Claude API's Workload Identity Federation, only the first exchange belongs to the workload.

Hop one: the pod reads the Kubernetes-projected service account token from the file at `AZURE_FEDERATED_TOKEN_FILE` and redeems it at Microsoft Entra's token endpoint, as a federated `client_credentials` assertion, for an Entra access token. The application's own code does this, or the Azure Identity client library does it if the project already uses that library.

Hop two: the Entra token is exchanged at `POST /v1/oauth/token` for an Anthropic access token. The Anthropic SDK performs this exchange and runs the refresh loop once it is given the identity token option, named `identity_token_provider` in Python. The timer can come off the estimate.